**Q: Is the Extend plugin just for one-off document jobs in a Claude chat, or can I set up something repeatable?**

You can set up something repeatable. Extend's listing in the Claude marketplace describes two stages. First, you build and test reusable extractors, classifiers and workflows, and the testing happens on real documents. Second, you run what you built at scale in your Extend workspace. The listing names that workspace as the place where the large-scale runs take place. This reusable side complements the direct tasks the listing also describes, where you parse, extract, classify or split documents from chat. Among the plugin's listed tools are `create_extractor`, `create_classifier` and `create_workflow`, whose names match the three reusable items.